**What is Claude Tag, and who can use it?**

Claude Tag, written as @Claude, is Anthropic's product for bringing Claude into Slack. A person tags @Claude in a conversation, and Claude reads the thread, understands the full context and reacts in real time. The idea is that Claude joins a team's channel and works where the discussion is already taking place. Anthropic's product page lists Claude Tag as available for Claude Enterprise and Team customers in Slack, so an organization on either of those plans is eligible.